To keep a config file short, the developer of a grant-application helper lists the uploaded instructions by ID only and says nothing about which revision to run. He assumes the live app will stay on whatever existed at launch.

With Agent Skills on the Claude API, the opposite happens. Leaving out `version` in the `container` parameter is equivalent to `"latest"`, so every request runs the newest version. If anyone in the workspace uploads a new one, production behavior changes immediately. The remedy is one value per environment:

```python
version = "skver_01AbCdEfGhIjKlMnOpQrStUv" if production else "latest"

container = {
    "skills": [
        {
            "type": "custom",
            "skill_id": "skill_01AbCdEfGhIjKlMnOpQrStUv",
            "version": version,
        }
    ]
}
```

In this Python snippet, production is pinned to a specific version that later uploads cannot alter, while development follows `"latest"` and picks up each edit automatically.